**Q: Our Claude summarization pipeline gets solid ROUGE numbers. That means the summaries are accurate, right?**

Not necessarily. ROUGE scores are a traditional empirical method for evaluating summaries, and the Claude Cookbook guide "Summarization with Claude" (August 7, 2024) considers them useful: they appear among its automated evaluation methods, and its Python setup installs the `rouge-score` package. The same guide warns, though, that ROUGE has limitations in capturing nuanced aspects of a summary, naming coherence, factual accuracy and relevance. Accuracy is thus one of the qualities that a good ROUGE result can't be trusted to confirm. Keep the metric, but treat it as one signal among several. The guide itself combines automated metrics with regular expressions and task-specific criteria.